**I changed something on my agent and no `agent.updated` webhook arrived. Doesn't it fire on every edit?**

It fires only when a new version of the agent is published. In Claude Managed Agents (beta), an update that creates no new version does not trigger `agent.updated`.

This event is one of four agent webhooks: `agent.created`, `agent.updated`, `agent.archived` and `agent.deleted` (permanent deletion). Together they follow the lifecycle of the agent resources in your workspace. Don't confuse them with the agent events that a session delivers on its event stream, which are a separate set. The webhooks tell you about the agent resource being created, versioned, archived or removed.